# Claude models in the Anthropic Ruby SDK, May 2025 to April 2026

The Anthropic Ruby SDK added support for new Claude models release by release, often together with the API features that accompanied them.

The series began with version 1.1.0 on 2025-05-22, which brought the Claude 4 models along with the Files API, the code execution tool and the MCP connector. Three more model releases followed in 2025. Version 1.4.0 (2025-08-05) added `claude-opus-4-1-20250805`. Version 1.10.0 (2025-09-29) paired Claude Sonnet 4.5 with context management features. Version 1.16.0 (2025-11-24) covered Claude Opus 4.5, Effort, advanced tool use features, Autocompaction and Computer Use v5.

February 2026 was dense. Claude Opus 4.6 and adaptive thinking landed in 1.18.0 (2026-02-05), and fast mode was enabled for `claude-opus-4-6` two days later in 1.19.0 (2026-02-07). An application on 1.18.0 therefore had Opus 4.6 but not its fast mode. Version 1.20.0 (2026-02-17) released `claude-sonnet-4-6`, and 1.29.0 (2026-04-07) added `claude-mythos-preview`.

Models also left the SDK, in two different ways. Version 1.3.0 (2025-07-28) removed older deprecated models outright. Version 1.23.0 (2026-02-19) deprecated haiku-3, which was a deprecation and not a removal in that release. Some of the models added in 2025 were later marked the same way: Sonnet and Opus 4 were marked deprecated in 1.34.0 (2026-04-14), and Claude Opus 4.1 in 1.45.0 (2026-06-05).